**Questions and Answers: How Outtake Differs from Legacy Security Tools**

*Why do traditional defenses struggle against AI-assisted attackers?*
Anthropic's July 2026 profile of the AI cybersecurity platform Outtake says malicious use of AI can be masked as something benign even where safeguards and controls are strong. It names three cases: convincing login portals made with code generation platforms, phishing distributed through agentic go-to-market tooling, and identities spoofed with image generation. Outtake CEO Alex Dhillon said AI makes the average attack both faster and deeper in the access it captures.

*What does each legacy tool cover?*
One slice of the attack chain, according to the profile. The public-data stage falls to threat intelligence tools, impersonations fall to brand protection tools, and internal systems fall to endpoint tools. Outtake instead unifies the full digital trust attack chain into a single defense.

*What does Outtake do with an impersonation?*
Its Recon Agent, built on Claude, goes beyond removing something like a cloned login page and investigates the full network behind it. The agent collects and classifies evidence, traces leads to connected infrastructure, and maps the adversary's network as a graph.

*What does an investigation produce?*
It ends in a report that explains how the investigation proceeded, profiles the threat actor, and reconstructs a timeline of the attacker's actions.

*At what scale does Outtake operate?*
The profile credits Outtake with scanning 20M+ potential cyberattacks in 2025 alone. Year-over-year, its annual recurring revenue grew 6x and its customer base grew more than 10x.